**Q: Updated the runner, but sessions are still on an old Claude Code version. We set `--exec-path`. Why?**

`--exec-path` is the likely cause. A Claude Code self-hosted runner normally runs its own binary for each session. If you use `--exec-path` or a `command` hook to start a Claude Code binary other than the runner's own, sessions run that other binary's version, whatever version the runner itself has.

The fix is to update that binary too, and to do so every time you update the runner, so the two don't drift apart. Self-hosted environments for Claude Code are in public beta on Team and Enterprise plans.